**Overnight background job versus a hand-built agent loop**

*We have two projects on Claude Platform. One is a long research task that should run asynchronously, and the other is an agent whose loop we want to control step by step. Is it the same product for both?*

Probably not. Anthropic offers two ways to build with Claude, and your projects fall on different sides. Claude Managed Agents is a pre-built, configurable agent harness that runs in managed infrastructure. It is best for long-running tasks and asynchronous work, which describes your research job. The Messages API gives you direct model prompting access and is best for custom agent loops and fine-grained control, so it suits the agent whose loop you want to write yourself.